**I'm new to this. Could someone give me a curl command I can paste to see our organization's Compliance Settings?**

This request retrieves them from the Claude API:

```bash
curl https://api.anthropic.com/v1/organizations/compliance_settings \
    -H 'anthropic-version: 2026-10-21' \
    -H "Authorization: Bearer $ANTHROPIC_API_KEY"
```

Set the `ANTHROPIC_API_KEY` environment variable first, since the key goes in the `Authorization` header as a bearer token. The `anthropic-version` header is optional for this endpoint. The call is a GET, and the URL takes no identifier because each organization has exactly one Compliance Settings resource. In the reply, `state.type` tells you whether the Compliance API is `"enabled"` or `"disabled"`. Claude Platform on AWS uses a regional host and AWS SigV4 signing instead of this command.